A hospital supplier's chargeback script asks for Claude spend belonging to the logistics department and gets an empty result. Staff in that department use Claude daily, and their projects carry a department label. The script lowercases every input, so it sends `logistics`, while the label's value is `Logistics`.

The script uses a project tag filter in the Usage and Cost Analytics API, a beta feature with the header `analytics-usage-cost-2026-08-24`. A project tag has a key (here, the department) and a value. Values are case-sensitive, so `logistics` doesn't match `Logistics`, and the filter returns no rows. Removing the lowercasing step and sending the exact case fixes this.

If the result stays empty, the tag key is the next suspect. Filtering for a value on a key that the organization never created matches nothing, so a mistyped key produces the same symptom.